Fields declared with `type: code` are not finished once their values have been pulled from a clinical note: each of them goes on to code validation, which is Step 3. Before that hand-off, the extracted record is written out following the output shape specified in rules.md. This sequence closes the extraction step of clinical-note-extract, a skill that Anthropic keeps in its anthropics/healthcare GitHub repository.